**Uncertain about an agent? Leave it paused**

Certainty is the bar for unpausing in one restore scenario on self-hosted Claude Managed Agents. If the servers couldn't start beforehand and no list of paused agents was captured, the administrator pauses all agents on the restored server, archived ones as well, after recording those already shown as `pausing` or `paused`. An unrecorded agent is released only if it definitely had no pause before the restore. The caution exists because `GET /v1/agents?include_archived=true` on restored data omits pauses newer than the backup.